A consulting firm's assistant, running on Claude Fable 5, turns spreadsheets into slide decks. Users stare at a blank screen during long jobs, and the developer keeps deleting one-off instructions from the conversation by hand.

Claude Fable 5.1 (`claude-fable-5-1`), the successor to Claude Fable 5 on the Claude API, is stronger at knowledge work with documents, spreadsheets and slides. It also improves long-running agentic coding, multistep research, vision, long-context retrieval and computer use.

Four additions come with it. `thinking.display: "updates"` provides progress updates, which addresses the blank screen. Turn-scoped `clear_at` system messages suit instructions meant for a limited stretch of the conversation. Per-message `effort` lets effort vary from one message to another. Content provenance is the fourth. Claude Fable 5.1 is now the previous Fable, and `claude-fable-5-2`, which has the same API surface plus four breaking changes, is preferred for new work.